**Q: Some of our machines are on old builds. Minimum Claude Desktop on 3P versions for hooks?**

Two version floors apply. Hooks in chats require Claude Desktop 1.52386.0 or later. Hooks from marketplace plugins require Claude Desktop 1.32352.0 or later to run in Code sessions.

A device that has reached 1.32352.0 but not 1.52386.0 meets the requirement for marketplace hooks in Code sessions but not the one for chats. If you distribute a hook, such as one that logs each prompt or blocks a tool call, through a marketplace plugin and want it in both chats and Code sessions, bring devices to 1.52386.0 or later, which satisfies both requirements.